Tool search changes what may be listed in `tools` on the Claude API. Because the tool search tool can find and call a deferred tool, marking an unready tool with `defer_loading: true` does not keep it out of reach. With search in the request, omit a tool until it is actually available. On that turn, append it with `defer_loading: true` and announce it with a `tool_addition` block in an appended `role: "system"` message (beta `mid-conversation-tool-changes-2026-07-01`), which keeps preserved thinking valid on models such as Claude Fable 5.2.